`content_sha256` is the `type` of the `precondition` object that UpdateMemory takes in Claude Managed Agents (beta). It ties the update of a memory, a text document in a memory store, to that memory's content hash. When the supplied hash does not match, the API answers `409` with `memory_precondition_failed_error`.

```
"precondition": {"type": "content_sha256", "content_sha256": ...}
```

The object may be left out. Among the memory operations only update accepts it, and create does not.